**I came back from a shoot with a pile of pictures that need the same fixes. Does Adobe for Claude make me do them one at a time, and which edits does it handle?**

You don't have to go one by one. Adobe for Claude, the Adobe plugin listed in the Claude marketplace, can edit photos individually or in bulk. Its listed photo edits are adjusting color and lighting, blurring or removing backgrounds, straightening images, and expanding or cropping photos. For your batch, you describe the change you want in the Claude conversation, for example straightening the images or removing their backgrounds.